The path parameter of `DELETE /v1/organizations/spend_limits/{spend_limit_id}` is the ID of a per-user override, for example the `id` that came back when the override was set. Deleting it drops the Claude Enterprise member back to any seat-tier, group, or organization default they inherit. Those default rows cannot themselves be deleted through this Spend Limits API endpoint. It needs an Enterprise Admin API key with `write:spend_limits`. In the Python SDK:

```python
import anthropic

client = anthropic.Anthropic()

deleted_spend_limit = client.beta.organization.spend_limits.delete(
    "spl_01RsTuVwXyZaBcDeFgHiJk"
)
print(f"id: {deleted_spend_limit.id}")
```